Eligibility for the Admin API, the home of the legacy Usage and Cost API endpoints, has two limits. Organizations on the claude.ai Team plan can't use it, and an individual Claude Console account can't create an Admin API key. A company that has a Claude Console organization can use the Admin API with that organization, which includes the usage report and cost report endpoints.